"Just try the same model again if it refuses," reasons the developer of a mystery-dinner script generator, who writes this into a request for `claude-opus-5-5`:

```json
"fallbacks": [{"model": "claude-opus-5-5"}]
```

The Claude API answers with a 400 `invalid_request_error` in this form:

```text
'{entry}' is not a valid fallback target for '{model}'. See this model's `allowed_fallback_models` on GET /v1/models/{model}.
```

Server-side fallback (beta, header `server-side-fallback-2026-07-01`) retries a refused request on another model, and each model has its own list of permitted targets. The error appears when an entry names the requested model itself, as here, a model outside the requested model's list, or a model that the caller can't access. The developer retrieves `GET /v1/models/claude-opus-5-5` with the beta, reads `allowed_fallback_models`, and names one of those models.